During code review of a carbon-reporting product's new Claude usage importer, a reviewer notices that the requests say nothing about which application is making them. The author asks whether there is a suggested way to identify it.

There is. For anyone building an integration with the Usage and Cost Analytics API (in beta), setting the User-Agent header is recommended, because it helps Anthropic understand usage patterns. The suggested form gives the app's name, its version and its URL:

```text
User-Agent: YourApp/1.0.0 (https://yourapp.com)
```

The author substitutes the importer's own name, version number and website. The header is an addition to what each request already has to carry: the `anthropic-beta: analytics-usage-cost-2026-08-24` header, an `anthropic-version` header, and the organization's credential.